`/goal` in Claude Code keeps Claude working toward a completion condition across turns, and that includes the periods when Claude depends on background work, meaning a subagent or a background shell command. As soon as such work finishes, Claude Code hands its result to Claude in the form of a new turn. The user has no need to type a prompt to get the session moving again.